**Where can I look up the exact model string, limits, and cost for Claude Sonnet 5.6?**

*I'm putting together a config file and a rough cost estimate before we switch our Claude API app over. Is there one place that has the numbers?*

Yes. The Claude Sonnet 5.6 overview page, at https://platform.claude.com/docs/en/models/sonnet-5-6/overview, documents the model IDs (the strings that identify the model in a request), the limits, and the prices.

For your estimate, keep in mind where you're starting from. Moving from Claude Sonnet 5.5, the price per token doesn't change. Moving from Claude Sonnet 4.6, 4.5, or 4, each token costs less on Claude Sonnet 5.6, but identical text comes out to roughly 30 percent more tokens, so budget for the higher count.